Does uploading a file for Claude from Python require a beta header? It does not, provided the installed Anthropic Python SDK is at 0.124.0 or a newer release. A project pinned to an earlier version needs an upgrade first. The header that older integrations send, `files-api-2025-04-14`, belongs to the beta period, and such code can be moved off it. The header-free way to reach the Files API, now out of beta, is the `client.files` namespace.